A developer who wants to cap the cost of a whole resumed turn cannot rely on the limits set inside a request. Under the Claude API's beta Resumable Messages feature, each request that the API serves is billed, and three settings reach no further than one request. Those settings are the `max_uses` of a server tool, `server_timeout_minutes` and `max_tokens`.